Writing and maintaining large JSON schemas is a major pain point in structured data extraction with Claude on Amazon Bedrock. A developer willing to accept results that are not quite as good as a dedicated schema's can avoid most of that work and still receive high-quality JSON. The method that offers this trade is the flexible schema approach: a single generic tool named `to_json` accepts any object, and the wanted structure is spelled out in the prompt.